**/call-summary**

`/call-summary` is a voice-of-customer skill that ships in the Sales plugin for Claude Cowork. It reads a folder of call transcripts and clusters them into named themes, giving counts and quotes for those themes. The skill is already structured for batch work of this kind and serves as a starting point for analyzing what customers say across many calls.